Streaming on the Claude Messages API delivers a response incrementally, using server-sent events. The model begins sending its answer before the full output is complete. An application can process the output as it arrives, updating its user interface or doing other work in parallel. Because users see the text appear in real time, streaming can significantly improve how responsive the application feels.